**Skip the mark lookup for some customers**

Looking for a mark, adding one and escalating a marked profile are normal steps when an Enterprise Frontier Safeguards (EFS) status is empty, but none of them applies to a customer who applies to Anthropic directly. No mark exists for that customer, and a blank status is possible until Anthropic's approval. Fetch the user profile once more, leaving out `user-profiles-` betas. If `programs.efs` is still blank, the customer can tell you how their application is going.